Elena, a translator at an agency, signs in with Google to start using Claude in Word. Her browser then shows a plain page with a Copy button, and nothing happens back in Word. She assumes the sign-in is stuck.

The sign-in is waiting for her. In the Claude for Microsoft 365 add-ins, Google sign-in for Vertex AI and MCP connector authorization both end on an OAuth callback page served from `pivot.claude.ai`. The page reads two parameters from the URL: `code`, a one-time authorization code, and `state`, a random value that the add-in generated earlier. It then shows the Copy button and tells her to paste the value back into the add-in inside Office.

Elena clicks Copy, returns to Word and pastes. The step is manual because the page is static: it has no server-side logic that stores, forwards or exchanges the code. The add-in on her machine performs the exchange.